**`isDesktopExtensionEnabled` and `isDesktopExtensionSignatureRequired` in Code sessions**

`isDesktopExtensionEnabled` and `isDesktopExtensionSignatureRequired` are Claude Desktop on 3P configuration keys that also affect Code sessions. In Claude Desktop 20.10192.0 or later, a Code session doesn't start the MCP servers that plugins bundle as `.mcpb` or `.dxt` files when `isDesktopExtensionEnabled` is `false`, or when `isDesktopExtensionSignatureRequired` is `true`. Either setting on its own has this effect.